**What is the Expo plugin I keep seeing in the Claude marketplace?**

The Expo plugin is listed in the Claude plugin marketplace on claude.com, at https://claude.com/marketplace/plugins/expo. Its listing describes it as "Official Expo skills for building, deploying, upgrading, and debugging React Native apps with Expo." It is a bundle of skills aimed at four stages of work on an Expo app: building it, deploying it, upgrading it and debugging it. The shorter tagline at the top of the listing reads "Official Expo skills for building, deploying, upgrading, and debugging Expo apps," and an "Add to Claude" button sits beneath it.